**I'm planning a nightly export of everyone's Claude Enterprise cap and how much they've used so far. Will I need to join several endpoints together?**

A single Spend Limits API endpoint already has those fields. `GET /v1/organizations/spend_limits/effective` returns every current member of the Claude Enterprise organization, and each row carries the resolved limit that applies to that person, the `source` level it came from (such as a per-user override or the organization default) and their period-to-date spend. Results are paginated, and the SDK and `ant` CLI fetch further pages for you. Since the export only reads, give it an Enterprise Admin API key with the `read:spend_limits` scope. That scope is also what `GET /v1/organizations/spend_limits/{spend_limit_id}` requires when you look up one spend limit by its ID.